Chatbot flows in Zoom Team Chat require an identifier for the target bot. A developer finds that identifier after setup, by looking in the Team Chat app/chatbot configuration. In the Team Chat environment variable reference that ships with the Zoom plugin, a partner-built Claude plugin in Anthropic's knowledge-work-plugins repository, the `.env` key for the identifier is `ZOOM_BOT_JID`, and its Required column reads "Chatbot flows".